**Splitting a large migration among several agents**

Nadia leads a framework migration that touches dozens of modules. A colleague described one Claude handing out jobs to other Claudes from a common to-do list, and Nadia is hunting for that setup in the Code tab of Claude Desktop.

Her colleague was describing agent teams: coordinated teams in which Claude, as team lead, assigns tasks to teammates from a shared task list. Agent teams are available in the Claude Code CLI and not in Desktop, so that exact arrangement means working in the terminal.

If Nadia stays in Desktop, she has two other options. Dynamic workflows run in Desktop and handle multi-agent work inside one session. Claude in Desktop can also message and manage her other sessions directly, which helps when she already has several migration sessions open in the sidebar.